**Q: Checking my understanding of faxing in Zoom Phone: uploading the fax file and actually sending the fax run on the same scope, so I don't need a separate upload permission?**

Correct. "Upload fax file" and "Send fax" list identical granular OAuth scopes in the Zoom plugin's reference (the oauth skill of `partner-built/zoom-plugin` in anthropics/knowledge-work-plugins). Both endpoints show these three forms:

```
phone:write:send_fax
phone:write:send_fax:admin
phone:write:send_fax:master
```

No upload-specific scope appears in the Fax group, so the resource name `send_fax` applies to the upload step as well. The first form carries no suffix, and the other two end in `:admin` and `:master`.